**Plan: take last quarter's transcripts, recorded on a model without preserved thinking, and replay them to test our move to Claude Fable 5.2. Any flaw?**

A fatal one: that replay can never show a prefix break. On the Claude API, a model with preserved thinking, such as Claude Fable 5.2, records the producing conversation (`system`, `tools` and every prior message) in each `thinking` block's `signature`. The API recomputes that record from what you send and requires a match. Blocks minted by a model without preserved thinking carry no such record, so the check has nothing to verify, even if your harness truncates or rewrites earlier turns. Capture a fresh slice on the target model. `drop_block_probe.py` prints the capture's model ids, which lets you confirm this.